**Q: My shell has an Anthropic API key and base URL exported for everyday work. That can't affect a Docker Compose upgrade of self-hosted Claude Managed Agents, can it?**

It can. Compose hands the values of those variables to your server, and the server then uses them for its model calls. Clear all three in the terminal where you run Compose commands:

```bash
unset ANTHROPIC_BASE_URL ANTHROPIC_API_KEY ANTHROPIC_AUTH_TOKEN
```

Do this when you set up that terminal, before running any Compose command for the upgrade. For commands that need to point to your server, such as `ant beta:sessions list --status running`, use a second terminal.